# Four gates to pass before adding tool search to a Claude application

Tool search lets Claude look up tools marked `defer_loading: true` and load them only when they are needed. The gates below are meant to be taken in order, and the first two concern whether the feature is reachable at all.

**Gate 1: Which API carries the requests?** The Messages API passes, on every model. Requests submitted through the Message Batches API pass as well, since they can include the tool. Managed Agents stops here, because tool search is not available there.

**Gate 2: Which platform hosts the model?** The Claude API, Microsoft Foundry, Claude Platform on AWS, Amazon Bedrock, and Claude Models on Google Cloud (whether Anthropic managed or Google managed) all pass. Amazon Bedrock (`bedrock-runtime`) passes on one condition: calls use the InvokeModel API. The Converse API does not offer tool search.

**Gate 3: Is the tool set too small or too uniformly used?** Standard tool calling, with no search, fits better when the app has fewer than 10 tools, when each request needs all of them, or when the definitions add up to less than 100 tokens. A calculator app with three tools ends its evaluation at this gate.

**Gate 4: Does any sign of scale apply?** One is sufficient:

- the tool count has reached 10 or more
- definitions consume over 10k tokens
- selection accuracy drops when new tools join
- multiple MCP servers are aggregated, at 200+ tools
- the library grows over time

An operations assistant with 60 tools that calls `claude-sonnet-5-5` through the Messages API on Microsoft Foundry clears all four gates. The same assistant built on Managed Agents would fail at the first.